For a class on entrepreneurship, a business student must explain how founders choose their first market. She is curious why a pair of experienced technologists building home robotics would begin at the stove rather than in some other part of the house.

The co-founders of Gambit Robotics, Nicole Maffeo and Eliot Horowitz, give her an example. According to Anthropic's case study on the company, they picked the kitchen because it cuts across demographics, cultures and income levels. That breadth mattered in two ways. It makes the kitchen a good environment for training models, and it makes cooking a problem worth solving for nearly everyone. Gambit's product, an AI kitchen device powered by Claude, follows from that choice: it coaches home cooks through any recipe in real time using a camera, thermal sensors and voice.